`/tmp/mc-bot.log` is the log to read when Agent Battle setup reports `bot failed — see /tmp/mc-bot.log`. According to the `/cwc-setup` playbook in the anthropics/cwc-workshops repository, the cause is usually one of two messages. `Cannot find module` indicates that the npm install was incomplete. `ECONNREFUSED` indicates that the server is not up yet, and the response is to wait 10 seconds and re-run.